To describe how a private equity deal is financed, Claude needs the senior debt (its multiple of EBITDA, rate and amortization), any subordinated or mezzanine debt, total leverage at entry as x EBITDA, and the equity contribution. To describe the entry, it needs entry EBITDA (LTM, last twelve months, or NTM, next twelve months), the EV / EBITDA entry multiple, enterprise value (EV), net debt at close, the size of the equity check, and transaction fees and expenses. Claude either asks for these or extracts them from prior analysis, as directed by the returns-analysis skill in Anthropic's anthropics/financial-services repository.